`overloaded_error` is the Claude API error type sent with HTTP status 529. It indicates that the API is temporarily overloaded, either because demand is high or because service capacity has been reached. The error is retryable. Clients should resend the request using exponential backoff, which lengthens the wait after each failed attempt.